Deployment waits until the end when a Claude Enterprise MCP tunnel install has a bad domain or ID saved by its setup component. An operator first edits the wrong values and leaves them undeployed, then obtains any credentials that the correct tunnel requires, such as a connect token or a setup token. Only after that comes the stage called **Deploy the correct value**. Research preview tunnels on a release earlier than 3.0.0 can't follow this sequence.